The northern division of an amateur football league has its own Claude organization under the league's parent. A volunteer developer with the division's key sees officials logging in and out but never an account deletion, and the record IDs do not match those in the league office's export.

Both observations follow from how the Activity Feed of Claude's Compliance API treats keys. Account-level activities, such as `account_deleted` or `trusted_device_enrolled`, are returned only to a parent organization key. A key for one linked organization gets that organization's copies of sign-ins and sign-outs in their place. A copy has an `id` of its own, separate from the original's, and its `organization_id` identifies the organization that received it, here the northern division. Matching the two exports on `id` will not pair them, and deletions must come from the league's key.